`--add-dir` is a Claude Code flag, and `additionalDirectories` is a setting that serves the same purpose. Either one lets Claude read and edit a sibling package or another repository from the same session. This matters when you launch `claude` from a subdirectory, because file access then covers that subtree only until you grant more.